**How to inspect a Claude Managed Agents workflow after its run ends**

In Claude Managed Agents (beta header `managed-agents-2026-04-01`), an agent with dynamic workflows writes its own workflow, a program that runs other agents and merges their results. These steps let you review what it wrote and what happened.

**1. Wait for the run's final event.** It carries the `result`:

```json
{
  "type": "workflow_run.status_ended",
  "id": "sevt_01ghi...",
  "workflow_run_id": "wrun_01J8XkN5uT3vHpLqRfWdY2",
  "result": { "type": "completed" },
  "processed_at": "2026-10-09T14:09:12Z"
}
```

**2. Wait for the session to be `idle`.** Ask for the workflow only when the run has ended and the session is idle.

**3. Ask the agent for the workflow.** Send a `user.message` that requests an exact copy and rules out a new run:

```text
Print the workflow that you started the run with, word for word, in one code block. Do not start another run.
```

**4. Read it with inline agents in mind.** An inline agent is one that the workflow defines. Its system prompt is the one that the workflow wrote, and the session agent's prompt doesn't apply to it. Its name and description also come from the workflow, except that the server assigns a name when the workflow supplies none. The model is the session agent's.

**5. List the run's threads.** Expect status `terminated` on all of them. The server archives every run thread no later than the run's end, and sometimes sooner, after the thread returns its result or the run is finished with it. Any thread still running or waiting on your client was stopped before being archived. Archived threads stay in the list, and you have nothing to archive yourself.